**Design note: where a measured Claude API latency search filters candidates**

A measured latency search compares many speed changes to a Claude API workload on an eval. After the sweep of configurations (settings of model, effort and thinking), candidates are narrowed at three points, each with its own rule. Two of the rules refer to the second wait, a wait tracked next to the one being optimized, which may carry a limit.

*Single changes.* A change measured alone is marked "dropped" on clear evidence: it misses the quality bar or the second-wait limit by more than the noise, or it made the thing it targets measurably worse.

*Budget cuts.* This filter is about money for measuring and applies when the budget can't hold every combination of changes. Changes go before configurations do. The survivors are the changes with the largest measured effects, plus any that moved the second wait. If configurations have to go as well, the best one for each of the two final results is preserved.

*Eligibility.* At the end, the unit judged is a configuration with the combination that it carries. To be eligible it must clear the quality bar, hold any second-wait limit, and fall within the cost limit per task.

From the eligible set the search takes the fastest on the chosen wait twice. One pick is restricted to candidates costing no more per task than the baseline, the current setup, and it reveals the gain available with no added spending. The other pick ranges over everything eligible. Shown side by side, their difference is what the additional dollars purchase.